**Q: I like to sign off on every action myself. What combination of settings makes Claude check with me each time it uses a connector tool?**

Two settings have to line up. First, leave the tool at **Needs approval** under the connector's tool permissions, and avoid choosing **Always allow** when Claude asks. Second, select **Manual** as the permission mode in the message box. In claude.ai and the Claude desktop app, use the button showing the current mode. In Claude for iOS and Android, select **+**, the **Permission** row, then **Manually approve**.

Check the mode before you start, since new conversations can begin in **Auto**. This covers Claude's own tool use. An interactive connector's in-conversation app can still use its connector's tools without a prompt, such as when you select something in it.